**Stopping a pipeline when sandbox code breaks**

*My nightly job has Claude run scripts with the Claude API code execution tool. I currently search Claude's reply for words like "error" and "failed" before publishing the output. There must be something sturdier?*

There is a field for it. When Claude runs shell commands through `bash_code_execution`, the output comes back in a `bash_code_execution_tool_result` block, and that block's `return_code` indicates success or failure. Have the job find blocks of that type and check `return_code` on them.

The words you are searching sit in `text` blocks, which contain Claude's explanation. The result block is the one that carries the code execution output itself.